Preventing memory leaks is the reason that the partner-built Zoom plugin's event-handling guide gives for removing listeners in a Zoom Video SDK for Web application. The removal call is the client's `off()` method, written as `client.off('event-name', handlerFunction)`. The guide's `ZoomEventHandler` class stores each registered handler in a `Map` named `handlers`, then unregisters them all in `destroy()` once the connection state is `'Closed'`.

```javascript
destroy() {
  this.handlers.forEach((handler, event) => {
    this.client.off(event, handler);
  });
  this.handlers.clear();
}
```